Priya leads a small backend team and has collected a review skill, a testing agent, two hooks and an MCP server connection for Claude Code. Whenever a new hire joins, she sends a long message explaining which file to copy where, and something always gets missed.

What she needs is a Claude Code plugin. A plugin is a single directory that holds skills, agents, hooks and MCP servers together with a file named `plugin.json`. That file is called the manifest, and it gives the plugin its name. Because Claude Code loads the whole directory as one unit, Priya no longer has to hand out loose pieces. She can share the plugin with her teammates, install it in several of the team's projects, or publish it to a marketplace.